An equity research associate adds a four-box summary to a slide and finds the bottom boxes covering the source line. A skill generated by ppt-template-creator, from Anthropic's anthropics/financial-services repository, guards against this with a Content Area Boundaries section. Custom textboxes, tables and charts must stay inside these limits so they do not overlap template placeholders like titles, footers and source lines. The section is filled in from this outline:

```
Content Area (for Layout [N]):
- Left margin: [X]" (content starts here)
- Top: [Y]" (below subtitle placeholder)
- Width: [W]"
- Height: [H]" (ends before footer)

For 4-quadrant layouts:
- Left column: x=[X]", width=[W]"
- Right column: x=[X]", width=[W]"
- Top row: y=[Y]", height=[H]"
- Bottom row: y=[Y]", height=[H]"
```

Her four boxes should use the quadrant coordinates.